**Which clouds offer async tools for Claude Managed Agents, and is it generally available anywhere yet?**

No platform has it as generally available. Async tools in Claude Managed Agents, which let an agent continue working and answer your messages while its tool calls run, carry beta status in all three places that offer them: the Claude API, Claude Platform on AWS, and Claude Models on Google Cloud (Anthropic managed). On each one you reach the feature through the Managed Agents API, by setting `async_tools` to `{"type": "enabled"}` when you create a session.

Check your model against your platform before you build, because the supported models aren't identical everywhere. The Claude API and the Google Cloud offering share one list of 14 models, while Claude Platform on AWS has a list of 11.